An invoice-extraction team has spent several rounds tweaking the prompt that it sends to the Claude API. Each round they keep whichever change raises the test score. The score keeps rising, yet the finance staff who use the tool report that nothing has got better.

Iterating against a score in this way is called hillclimbing, and the scored test set is the eval. When the eval is broken, hillclimbing multiplies the misdirection: every round "improves" an artifact of the eval while real performance stays put, and the team ends up with nothing to ship. The fix is to stop iterating and run an eval health audit, examining the cases, harness, metrics, grader and available signal in the actual code, config and data. That audit belongs before round 1 of any hillclimb.